`~~lab platform` is the placeholder for the Lab platform connector category in the Bio-Research plugin, part of Anthropic's anthropics/knowledge-work-plugins GitHub repository. Benchling is the server listed for it, but the entry carries a warning: it is only a placeholder, with its MCP URL not yet configured. The category names no other options.